While tidying documentation for Anthropic's claude-tag-plugins project, a technical writer named Mei finds a helpful script that a former colleague wrote. She would like to pass it along, but she did not write it and cannot present it as her own.

Section 7 ("Third-Party Work") of the claude-tag-plugins Individual Contributor License Agreement v2.2 gives her a route. Contributors represent that their Contributions are their original creation, so work by someone else goes to Anthropic, PBC separately from any Contribution. Mei has three things to do. First, she submits the script apart from her own work. Second, she identifies the complete details of its source and of any license or other restriction she is personally aware of, including but not limited to related patents, trademarks, and license agreements. Third, she conspicuously marks the work with this wording, naming the third party in the brackets:

```
Submitted on behalf of a third-party: [named here]
```